A developer building a recipe-planning chatbot has opted into picking up unfinished Claude turns with a token. One response stops partway, and she finds two sets of advice: the page for the other feature she uses says one thing about that stop, and the guidance on resuming turns says another.

The feature in play is Resumable Messages, a beta on Claude Platform that a request turns on with the beta header `resumption-2026-10-08`. It lets an application resume a turn by sending a resumption token. Once a request enables Resumable Messages, the Resumable Messages troubleshooting fixes take precedence. Where another feature's page describes steps for the same stop, those steps are replaced. Because her chatbot's requests enable the beta, she follows the Resumable Messages fix for the stop and sets the other feature's steps aside.